**Say I'm deep in a Claude Code session and want to ask a quick question about the codebase without derailing it. Any trick for that?**

Agent view covers this, and Anthropic named it as a pattern among early users of the feature. While you are in the middle of a Claude Code session, press the left arrow to open agent view, the list of all your sessions. Start a related task or ask your quick codebase question there. Then press the right arrow to go back into what you were doing. When the answer lands, peek, the preview of a session's last turn, shows it to you.